**Why a "Restricted" role doesn't take a feature away**

Placing a Claude Enterprise member in a group whose custom role leaves Cowork off won't block Cowork if a role from another of their groups turns it on. A single grant is enough. The exception runs the opposite way: one role restricting the Claude Mobile apps is sufficient for that restriction to hold. Apart from mobile restrictions, role permissions are merged as a union, which is why they are described as additive.